The founder of a skincare line asks which products are her best performers so she can plan next month's posts. She has not said what "best" means. The content-strategy skill in Anthropic's Small Business plugin calls the risk here missing the composite picture. "What's selling" can be measured by revenue, margin, velocity, customer lifetime value or retention, and each metric tells a different story. Choosing the wrong one puts products first that look good once but don't bring repeat customers. The skill's bad example assumes "top seller" means highest revenue and ranks by revenue only. It tells Claude to ask instead: "How do you measure success? Revenue? Profit? Customer lifetime value? Repeat purchases?" Claude then ranks by the metric the owner chooses, or combines multiple metrics for balance.